**Runbook: go-live check for SPIRE federation with the Claude API**

Complete steps 1 to 4 before integrating an Anthropic SDK. They confirm that the workload's JWT-SVID, the signed SPIFFE token exchanged for a Claude API access token, has the claims that the Workload Identity Federation rule expects.

1. **Get an attested shell.** The Workload API attests its caller. On Kubernetes, use `kubectl exec` or similar to enter a pod that meets the registration entry's selectors and has the agent socket mounted. On a VM or bare-metal host, act as the user or process matching the `unix:` selectors. An unattested host shell yields `no identity issued`, the most common failure at this stage.

2. **Fetch and decode.**

   ```bash
   spire-agent api fetch jwt \
     -audience https://api.anthropic.com \
     -socketPath /run/spire/sockets/agent.sock \
     -output json \
    | jq -r '.[0].svids[0].svid' \
    | jq -rR 'split(".")[1] | gsub("-";"+") | gsub("_";"/") | @base64d | fromjson'
   ```

   For a non-SPIRE implementation, substitute its CLI or Workload API client and keep the same decoding.

3. **Adjust for your SPIRE version.** The JSON output is a two-element array holding the SVID response and the bundle response, and `.[0].svids[0].svid` selects the bare token. If `-output` doesn't exist in your version, pipe the default labeled block through `awk '/^[[:space:]]*eyJ/{print $1; exit}'` instead.

4. **Compare claims.** `iss` must be the registered OIDC Discovery Provider URL, `sub` the workload's SPIFFE ID, and `aud` must include `https://api.anthropic.com`.

5. **Run an exchange through the SDK.** Success produces an `access_token` beginning `sk-ant-oat01-`.

6. **On an opaque `401` `authentication_error` (`Authentication failed`),** read the deny reason in the Claude Console at `platform.claude.com/keys/workload-identity?tab=history`. Compare SPIRE Server's `jwt_issuer` with the registered issuer URL, since a difference there is the most common SPIRE-side cause.